Google Tag Manager Skills by PaidSync.ai is a plugin listed in the Claude marketplace. PaidSync made it, and the listing files it under two categories, Marketing and APIs. Its developer tier is Verified, a label that the marketplace gives to plugins from developers whose identity Anthropic has verified.